Halfway through paging `GET /v1/compliance/activities` for Security posture activities, a request fails, and it is still failing once the retries for Compliance API errors are used up. The integration should stop this run. Each scheduled run of the Activity Feed loop covers its entire look-back window from the beginning, so the following run reads that whole window again, and deduplication on `id` drops what was already stored. This is the handling for failed runs: end the run and let the next one re-read.